/plan-payroll is a skill in the Claude for Small Business plugin that forecasts the next 30 days of cash. Claude reads the bank balance, open invoices, bills due and incoming settlements, then builds a 30-day cash view that marks the low point and the payroll dates. The result gives a clear read on whether payroll is covered. The user reviews the forecast and chooses either to chase overdue invoices or to skip ahead to the next payroll.